**When an MCP server sends an invalid reply**

A Model Context Protocol server can send Claude Code a reply that is not valid MCP, and Claude Code leaves such a reply unread. An unread reply doesn't tell you whether the request was carried out, so confirm that before sending the request again. The person to notify is the MCP server's author. The error to pass along reads `The server's response is not a valid MCP response, so it was not read`.